To reconnect with a `Last-Event-ID`, a client first needs an event ID from the server. For that reason, a Model Context Protocol server opening a server-sent events (SSE) stream over Streamable HTTP is required (MUST) to send, right away, an event that has an `id` and `data` set to an empty string. This priming rule comes from SEP-1699, created on 2025-10-22. It reflects the design as accepted; later changes appear in the current MCP specification and its changelog.